After cleaning up his saved requests, a developer of a spreadsheet-analysis agent sees every replayed request reported as a `tool_set_changed` break. His cleanup deleted the code execution tool from each capture so that nothing would run while he tested Claude Fable 5.1.

The deletion itself produced the result. With preserved thinking, each `thinking` block's `signature` records the system prompt, the set of `tools` and the messages before it, and the Claude API requires a match when the block is replayed. The tool set is part of that comparison, so removing a tool turns every request into a `tool_set_changed` break and invalidates the test.

He should restore the original `tools` and block calls by setting `tool_choice` to `none`, which sits outside the compared prefix. The replay script `drop_block_probe.py` applies that setting on every request that declares tools.